**Worked example: a learned cache-eviction algorithm**

The invention-intake skill in the ip-legal plugin of Anthropic's claude-for-legal repository includes this sample invocation:

```
/ip-legal:invention-intake "a new cache-eviction algorithm that uses a learned model rather than LRU; conceived Q1 this year, not yet disclosed, engineering prototype in internal staging"
```

Suppose the algorithm runs server-side with no observable output pattern, and that its eligibility under § 101, the US subject-matter eligibility standard, looks like a close call.

**Eligibility.** The skill instructs Claude to defer here. A borderline case under Alice/Mayo is flagged for specialist review, because § 101 is an area where practitioners routinely disagree.

**Detectability.** This screen asks whether the company could tell if a competitor infringed, and it has to be flagged before strategic value. An undetectable invention that would rate as high strategic value as a patent is usually worth more strategically as a trade secret. PURSUE cannot be recommended for such an invention unless the trade-secret alternative is addressed.

**Strategic value.** The question depends on the company's patent strategy. Under an offensive strategy, Claude weighs whether the asset is assert-worthy, with a broad mechanism claim valued above a narrow, easily designed-around one. Under a defensive strategy, which protects freedom to operate, it checks whether competitors file in this area; if nobody does, the filing is wasted spend. Under a licensing strategy, it asks who would pay and under what circumstances.

**Next step.** Two of the memo's five options address these flags directly: a transmittal to outside counsel for § 101 or patent-vs-trade-secret judgment, or a note to whoever owns trade-secret classification. The other three are a prior-art search request, follow-up questions to the inventor, and a decline with the standard thank-you and an archived reason.